**`client_assertion` in the Okta token request**

`client_assertion` carries the proof of identity that a workload sends to Okta when requesting a token for Workload Identity Federation to the Claude API. Its value is a JWT in the RFC 7523 format, which the workload builds and signs with its Okta app's private key. A companion field, `client_assertion_type`, is sent with it. In Python, with a signing helper written by the developer:

```python
data={
    "grant_type": "client_credentials",
    "scope": "anthropic.access",
    "client_assertion_type": "urn:ietf:params:oauth:client-assertion-type:jwt-bearer",
    "client_assertion": build_signed_client_assertion(),
}
```